**Reasoning stays free while the visible answer is constrained**

An extraction service may want strict control over what Claude returns without limiting how it reasons. The Claude API allows this for two fields. When the text block is restricted to JSON through `output_config.format`, Claude does its working in thinking. When an end marker is listed in `stop_sequences`, the marker has no effect if it shows up during thinking, because matching happens only outside it.